An analyst at a company that summarizes earnings calls tries to predict the discount on retries after refusals. His formula multiplies the entire transcript length by a price difference, and it doesn't match the `usage` he gets back.

The discount is fallback credit, a Claude Platform beta (header `fallback-credit-2026-07-01`) that bills cached tokens as reads when a refused request is retried on another model, called the fallback model. Three rules set its size. First, the amount is measured on the prompt as the fallback model counts its tokens. Second, it never exceeds what the refused request read from its own cache, so the ceiling is that read count and not the transcript's length. Third, the credit values the cache at the 5-minute cache write price.

His formula should use the fallback model's token count, cap it at the refused request's cache reads, and apply the 5-minute write price.